**Q: When the enterprise-search plugin merges duplicates, it still cites every place the information showed up, right? I'd hate to lose track of the email just because the doc said the same thing.**

That's right. The knowledge-synthesis skill in Anthropic's enterprise-search plugin, part of the anthropics/knowledge-work-plugins repository, gives Claude four instructions for merging duplicates found across tools. Claude is to combine them into a single narrative item and cite all the sources where the information appeared. The most complete version serves as the primary text, and unique details from each of the other results are added to it. If an email and a design document both record a decision, the merged item cites both and keeps any detail that only one of them contains.